**Just got Bedrock access. I know Claude Haiku 4.5 as `claude-haiku-4-5-20251001` from the Claude API. What changes when I call it through `bedrock-runtime`?**

Three things get added. On Amazon Bedrock's `bedrock-runtime` endpoint, Claude models older than the 4.6 generation keep the snapshot date, gain `anthropic.` at the front and gain `-v1:0` at the end:

```text
anthropic.claude-{name}-{major}-{minor}-{YYYYMMDD}-v1:0
```

For Claude Haiku 4.5 that produces `anthropic.claude-haiku-4-5-20251001-v1:0`. The third addition comes when you make the call: place an inference profile prefix, such as `global.` or `us.`, ahead of that ID. This pattern belongs to `bedrock-runtime` specifically. Amazon Bedrock's `bedrock-mantle` lists these older models by an ID that has no date.